**The alert-watch routine's shadow period**

The alert-watch routine in Anthropic's On-Call Kit (anthropics/oncall-kit) runs in shadow until the evidence clears the bar. In shadow, Claude posts diagnoses to a review channel while humans handle incidents as before. Two weeks triggers a mandatory review, not automatic graduation, so elapsed time alone does not take the routine live. Paging gets its own go/no-go decision after that.